Credential rotation for MCP tunnels on Claude Platform (research preview) covers two items, the tunnel token and the server certificate. Both should be rotated on a regular schedule, and right away whenever compromise is suspected. Storage matters as well: private keys and tunnel tokens should be protected at rest by the same secrets-management practices the organization already follows.